A freelance ad designer wants to study a niche pet-supply label's campaigns and is puzzled when the search prints only a pair of empty brackets. She wonders whether the tool is broken.

An empty result can be the expected answer. QuickDesign's Spy Brands library, its collection of competitor ads, is curated rather than exhaustive, so a brand that has not been indexed yet produces an empty list:

```bash
quickdesign spy brands --search "<X>"
```

For an unindexed brand, this command returns `[]`. Before v0.6.0 of the QuickDesign CLI, that result was a dead end. An add path now exists through `quickdesign spy add`, which registers the missing brand. The QuickDesign skill for Claude says to use it carefully: the endpoint is auth-only with no rate limit, and a misadded brand needs manual cleanup until `spy remove` ships.